# How to trace a request blocked by Inference hooks

With Inference hooks, an organization's endpoint inspects requests and returns an allow or deny verdict. A denial blocks the request and produces an `inference_hooks_request_denied` activity in the Compliance API feed.

**1. Fetch the denials.**

```
GET /v1/compliance/activities?activity_types[]=inference_hooks_request_denied
```

Keep paging until `has_more` is `false`, because a page can hold fewer than `limit` activities while more remain.

**2. Find where the request came from.** The optional `surface` field names the product surface, for example `"claude-ai"` or `"claude-code"`. Read it before using `conversation_id`, since the format of that identifier depends on the surface. `conversation_id` is filled in only when available.

**3. See what was denied.** The `event` field repeats the value that the endpoint received as `type`.

| `event` | What was inspected | When |
|---|---|---|
| `"prompt"` | The request's prompt | Before the model ran |
| `"tool_call"` | The tool calls in a model response | Before any of them ran |
| `"file"` | An uploaded file | Before it was stored |

Treat a missing `event` as `"prompt"`.

**4. Match the denial to other records.** Two identifiers serve different systems. `request_id` comes from Anthropic and is the same value that was sent to the endpoint as `request_id`, so it lines up with what the endpoint received. `reference_id` comes from the endpoint itself and identifies its scan. Use it to find the corresponding record in the inspection provider's console. It is set only when the endpoint returned one.